**Q: I'm new to this. My Claude Code slash command runs fine, but how do I judge whether it's actually pleasant for other people to use?**

The testing guide in the plugin-dev command-development skill (anthropics/claude-plugins-official) has a usability checklist of eight items for that purpose. Before the command is even run, its name should be intuitive, its description should be clear in `/help`, and its arguments should be well-documented.

The other items concern what happens during and after a run. Error messages should be helpful, and output should be formatted readably. A long-running command should show progress. Results should be actionable, and edge cases should have good UX (user experience) too.